**Arrow keys and Space on the band above the prompt**

With focus on a mod's button in the band above Claude Code's prompt, you can press it with Space as well as Enter, since both keys trigger `abovePrompt:press`. The horizontal arrows duplicate the Tab keys there too. Right focuses the following control, like Tab, through `abovePrompt:next`, and Left focuses the preceding one, like Shift+Tab, through `abovePrompt:previous`. These additional defaults come from the keybinding context named `AbovePrompt`.